**Worked Example: Investigating Slow Requests with ClickHouse Cloud**

Consider a hypothetical team whose application has begun answering some requests slowly. The team keeps its telemetry, the records of how the application behaves, in ClickHouse Cloud, a fully managed analytical database. Here is how the claims in the product's Claude Marketplace listing line up with each part of the investigation.

*Getting the data in.* The application produces a steady stream of records while several people run queries at once. The listing's real-time analytics claim addresses this situation: ClickHouse Cloud ingests millions of rows per second and copes with the most heavily concurrent workloads, all without compromising query speed.

*Having the detail on hand.* The team wants complete records of the slow period. According to the listing, ClickHouse Cloud keeps full-fidelity telemetry affordable to retain and fast to query.

*Finding the cause.* Slow requests are one of three problems named under observability, the others being failed workflows and poor AI responses. The listing says the service supplies developers, SREs (site reliability engineers) and their agents with the evidence to resolve incidents and improve how an application behaves.

*Bringing in another agent.* Suppose the team already runs an AI agent of its own. Other AI agents can query the same data through ClickHouse's MCP (Model Context Protocol) server, so that agent can join the investigation. This matches the listing's account of who uses ClickHouse Cloud, which names data engineers, developers and AI agents querying millions of rows per second.